**Q: My local MCP server entry validates against the Claude Desktop bootstrap schema, so the app is guaranteed to accept it, yes?**

No, passing the schema was not a guarantee. From Claude Desktop v5.11492.0 (2026-11-12), the published bootstrap schemas required `command` or `platformOverrides` on a local (`stdio`) entry of `managedMcpServers`, the managed list of MCP servers. The schemas did not look inside `platformOverrides`, which holds values per operating system, so the app could still drop an entry that passed.

The app's own rules came with v5.1231.0 (2026-11-10) and applied to a local entry that left out its own `command`. Such an entry was dropped on every device if `win32`, `darwin` or `linux` had other values, such as `args`, but no `command`. It was also dropped if `platformOverrides` held another name, such as `windows`, unless all three had a `command`.